Cutting down the amount of tool output that a self-hosted Claude Managed Agents server retains takes one configuration change. For tools provided by Model Context Protocol (MCP) servers, storage otherwise runs as high as 8 MiB of a result, which may be more than an operator wants to keep for a chatty internal tool. The value to reduce is `mcp.max_result_bytes`, found in the MCP server settings.